**Which organizations could auto-delete idle sessions as of Sep 10, 2026**

Organizations that run Claude Desktop on third-party (3P), meaning Claude Desktop with model inference sent through a provider they configure, could have idle sessions deleted automatically as of Sep 10, 2026. On that date Anthropic's changelog named these organizations as the ones with access. The feature open to them, which permanently clears idle chat, Cowork and Code sessions after a number of days set by an admin, is called session retention.